Holding RNA counts and ATAC counts for a multiome experiment in one object, with each modality as its own AnnData under the keys `'rna'` and `'atac'`, is the input layout that Anthropic's bio-research plugin recommends for MultiVI in its scvi-tools skill. The workflow relies on four Python packages: `scvi`, `scanpy` (`sc`), `numpy` (`np`) and `mudata` (`md`). The last of these reads the container format, which is called MuData.

```python
import mudata as md

mdata = md.read("multiome.h5mu")
print(f"RNA: {mdata.mod['rna'].shape}")
print(f"ATAC: {mdata.mod['atac'].shape}")
```